**Briefing: why Claude stood out among Canva's AI tools**

**Situation.** Canva, the design and collaboration platform, offered its employees AI tools from more than one vendor. Anthropic's customer story reports that in this setting the demand for Claude licenses quickly ran ahead of supply. Samantha Garrett, head of Canva's internal AI Solutions team in the IT Department, said that people were "begging for Claude accounts—literally," and described Claude as "an extremely popular choice over the last six months."

**Factor 1: coding.** Canva's engineers used Claude to write and optimize code, and the story says they gave "overwhelming feedback about Claude's excellent capabilities" in that work. The story does not name a model version.

**Factor 2: interface and manner.** Beyond technical capability, the story names Claude's approachable interface and its communication style as key differentiators. Garrett's account of employees' impressions was this: "People can't pinpoint it, but Claude has this vibe in the way it responds. The way it communicates leaves you feeling warm afterwards."

**Factor 3: enterprise readiness.** Canva deployed Claude for Work, listed in the story as the Enterprise plan. Garrett said, "We felt Claude was built enterprise-first, with all the features we truly care about." She acknowledged that it was very early days for Claude for Work. Canva was nonetheless impressed by the roadmap and saw the product as one that would keep evolving in ways that matched what the company needed.